Nadia's nonprofit manages Claude Desktop from a web console, and she cannot find a field for one setting on any of its pages. She is about to conclude that it cannot be set centrally.

For Claude Desktop on third-party (3P) deployments, the "Works with" column of the configuration reference settles it. A key with the "Admin Console" badge takes effect where the organization manages the app from the Enterprise Admin Console. If the badge has no hover text, the hosted configuration can hold the key. She sets it on the console's pages or, where no page has a field for it, by importing a configuration file or through the Admin API.

A key with no badge, marked "Not available" in its entry, is different: the hosted configuration can't hold it, so the console can't set it. `bootstrapUrl` is one such key. Nadia's key has a plain badge, so she imports a file.